After a session is moved in from another product, Claude's earlier turns may be nowhere in the exported transcript. The same transcripts omit what Claude said on voice calls, banners for helplines and election information, memory, internal tools, and the inputs and results of many other tools. These omissions, among others, are expected for Claude Duet sessions (`product_surface` `claude_duet`), which the Compliance API remote session endpoints return in beta to Claude Enterprise organizations.